**Q: I'm new to this. If I ask for a competitor deck using the competitive-analysis skill in anthropics/financial-services, why would Claude question me first instead of just starting the research?**

A: Because the skill's Phase 1 instructs it to. The `competitive-analysis` skill in Anthropic's anthropics/financial-services repository tells Claude to use the `ask_user_question` tool to pin down what you want before doing any research or building any slides, and not to guess. The reasoning it gives is that the phrase covers very different deliverables: a 20-slide peer benchmarking deck and a 5-slide market map both count as "competitive analysis", yet their shapes are completely different. To keep it short, Claude is told to gather the answers in a single round if it can, and the tool accepts up to 4 questions.